# Note to a new teammate who now owns the Claude model router

You are taking over the code that picks a Claude model for each request, so here is what that code is responsible for on the Messages API.

Our stored history contains `role: "system"` messages. Only select Claude models accept them; Claude Opus 4.7, for one, answers with a 400 error. Never delete them from storage. The router builds each request, and when the chosen model doesn't accept such messages it omits them and moves whatever instructions or tool changes the model needs into that request's top-level system prompt and tools.

That edit may look dangerous. Models with preserved thinking, such as Claude Opus 5.5, run a prefix check: a thinking block (reasoning from an earlier turn) is tied to the `system`, `tools` and messages that came before it. On the Claude API the check skips models without preserved thinking and their blocks, so the temporary version is safe for requests to those models.

The risk is in coming back. Once a model that accepts system messages is chosen again, send the full stored history with the original system prompt and tools. Reusing the modified version can fail the prefix check and return a 400 error.

The router also owns the `thinking` setting. Models with preserved thinking reject `thinking: {"type": "enabled"}` with a 400 error, so when a conversation arrives from a model whose requests used it, send `"adaptive"` or leave `thinking` out, which also gives adaptive thinking there.

For a second pair of eyes, run `claude update`, open Claude Code in the repository that builds our requests, and enter:

```text
/claude-api preserved-thinking-migration
```